To size its worker pool, a resume-feedback tool downloads every company-wide Claude limit and loops through the rows hunting for one model name. Claude Platform's Rate Limits API can do that filtering itself. The organization endpoint, `/v1/organizations/rate_limits`, takes a `model` query parameter that accepts any model ID or alias and returns only the entry containing it. In Python, with an Admin API key in `ANTHROPIC_API_KEY`:

```python
import anthropic

client = anthropic.Anthropic()

for entry in client.organization.rate_limits.list(model="claude-opus-5-6"):
    for limit in entry.limits:
        print(limit.type, limit.value)
```

The returned limits belong to the whole group, so other models in its `models` list count against them too. A string matching no group yields a 404 error. The shortcut exists at the organization level only: the workspace rate limits endpoint doesn't accept `model`.